Delegation is paired with Diligence in one loop, and Description is paired with Discernment in another. An instructor working with the 4D AI Fluency Framework can present the two loops to students as strategic and tactical processes that connect to each other. Faculty and instructional designers learn to teach them that way in Teaching AI Fluency on Claude Academy.